Model support for structured outputs (schema-following responses on Claude Platform) can be grouped by family.

- Fable: `claude-fable-5-2`, `claude-fable-5-1`, `claude-fable-5`
- Mythos: `claude-mythos-5-2`, `claude-mythos-5-1`, `claude-mythos-5`, `claude-mythos-preview`
- Opus: `claude-opus-5-6`, `claude-opus-5-5`, `claude-opus-5`, `claude-opus-4-8`, `claude-opus-4-7`, `claude-opus-4-6`, `claude-opus-4-5-20251101`
- Sonnet: `claude-sonnet-5-6`, `claude-sonnet-5-5`, `claude-sonnet-5`, `claude-sonnet-4-6`
- Haiku: `claude-haiku-5-5`, `claude-haiku-4-5-20251001`

Anyone using Claude 5.5 or an earlier model should follow the separate structured outputs guidance written for those models.